After a week of trial runs, a QA engineer called Sam has cluttered a test account with dummy entries. Sam wants a cleanup script that sees what is there, inspects an item, and removes the ones that were only tests.

Three operations in the Zoom Revenue Accelerator API cover this, as listed in the Revenue Accelerator reference of the Zoom plugin, a partner-built Claude plugin in the anthropics/knowledge-work-plugins repository:

```
GET    /zra/conversations                     listAllConversations
GET    /zra/conversations/{conversationId}    getConversationDetail
DELETE /zra/conversations/{conversationId}    deleteConversationById
```

The first lists conversations, the second gets one conversation's information, and the third deletes a conversation by its ID. Reading and deleting share the same path, with the HTTP method deciding the action. All three paths follow the base URL `https://api.zoom.us/v2`, and their `/iq/` versions are marked deprecated.